A Horoshop (Хорошоп) seller who sees a connector error, needs to add or replace the store connection, or wants to confirm that the plugin is active and the store is linked has a dedicated skill for these questions. In Store Manager for Horoshop by MakeBox, listed in the Claude marketplace, that skill is named connect-horoshop.